**Claude Platform on AWS URL for counting tokens**

`https://aws-external-anthropic.$AWS_REGION.api.aws/v1/messages/count_tokens` is the Claude Platform on AWS address of the beta token-counting method. A POST to it returns the number of tokens in a Claude message without creating the Message. Its path starts directly at `/v1`. The Amazon Bedrock address differs in two ways: it uses the `bedrock-mantle` host, and it inserts `/anthropic` before `/v1`.

```text
Claude Platform on AWS:
POST https://aws-external-anthropic.$AWS_REGION.api.aws/v1/messages/count_tokens

Amazon Bedrock:
POST https://bedrock-mantle.$AWS_REGION.api.aws/anthropic/v1/messages/count_tokens
```